Adding a repository to `read_only_repositories` can fail in the beta Claude Tag API if the Bundle gives write access to that repository and the same request omits the `repositories` field. The response in that case has status 400. Inside its details, an array named `repositories` holds the entries at fault, unchanged from the request and in the request's order. The error code is `repository_writable`, and the details follow the type `BetaRepositoryWritableErrorDetails`.